`useAutoModeDuringPlan`, `syncClaudeAiSkills` and `syncClaudeAiPlugins` are deny-only keys in Claude Code. A `false` from any admin source (remote settings, MDM or OS-level policy, or a managed settings file) turns the behavior off. A developer can also turn it off on their own machine with a `false` in user or local settings. One exception applies to `useAutoModeDuringPlan`: a `false` in a user or local file that the developer leaves out with an option such as `--setting-sources` doesn't count, in v2.1.314 or later.

```json
{
  "syncClaudeAiSkills": false
}
```